Qonto's AI agents require user confirmation for any action with a financial or customer relationship impact. According to Anthropic's case study, the review screen shows just enough to approve a transfer or judge whether an insight's data is accurate, and on the most sensitive use cases deterministic checks sit alongside the model. Sophie Cornay, Business Unit Manager of Qonto's AI Lab, said "Regulation is our moat." She added that the agent can prepare, recommend and give insights, but the user makes the decision: "AI doesn't reduce responsibility, it changes where it sits."